`agent_toolset_20260401`, the prebuilt toolset in Claude Managed Agents, can be narrowed to chosen tools. Setting `enabled` to `false` in `default_config` turns the default off, and each `configs` entry with `enabled` set to `true` opts one tool back in. This configuration leaves only `bash` and `read` enabled, under the `auto` permission policy, which has the server evaluate each call:

```json
{
  "tools": [
    {
      "type": "agent_toolset_20260401",
      "default_config": { "enabled": false, "permission_policy": { "type": "auto" } },
      "configs": [
        { "name": "bash", "enabled": true },
        { "name": "read", "enabled": true }
      ]
    }
  ]
}
```